Anthropic's Founder's Playbook names a first step for creating workflow lock-in, the embedding of a product in customers' work that makes it harder to leave: ask Claude to map the current customer base by integration depth. For each customer segment, the map identifies the workflows built on top of the product and the integrations that the segment depends on. According to the guide, the result shows where the product is sticking and where it needs to go deeper.